More than 24 hours of silence in the deploy feed, with deploys continuing to land, is the condition for a starter alert meant to let a rule catch a regression so that detection doesn't depend on someone noticing. In the story behind it, a human spotted the quiet feed only six days in. Adding the alert is the last step of INC-142, the fictional webhook incident worked through in the deploy-rollout triage reference of Anthropic's On-Call Kit.